A site reliability lead at a media company is cleaning up after a migration and has an old token issuer in the Claude API organization that her team no longer uses. She wants to retire it through the API. The Federation Issuers endpoints include an archive operation for this. It is a `POST` to the issuer's path with `/archive` appended:

```
POST /v1/organizations/federation_issuers/{federation_issuer_id}/archive
```

She replaces `{federation_issuer_id}` with the ID of the federation issuer in question. The `/archive` suffix matters, because the same `POST` without it is the update call. As with every federation issuer operation, archiving requires an OAuth access token with the `org:admin` scope, obtained from `ant auth login --scope org:admin` or a workload identity federation rule. An Admin API key is not accepted.